**What's the zero data retention status of Claude Managed Agents, and which endpoints does it cover?**

Managed Agents, including session threads (the separate threads in which the agents of a multiagent session work), is not eligible for zero data retention (ZDR). There is one exception: self-hosted Managed Agents under Legacy ZDR. Sessions are stateful resources, and their transcripts persist until you delete them. The endpoints that this data-handling status applies to are `/v1/agents`, `/v1/sessions` and `/v1/environments`. Managed Agents is a beta feature that requires the `managed-agents-2026-04-01` header.